An auction-catalog writer wants to record a header from each Claude API response first and pull in the body afterward. Its developer tried `.with_raw_response` in the Anthropic Python SDK and found the body already loaded.

That is how `.with_raw_response` works: it reads the full body when the request is made. The exception is a method that streams its result, as with `stream=True`. To decide when the body is read, use `.with_streaming_response`, which reads nothing until a reading method such as `.text()`, `.iter_lines()` or `.parse()` is called.

```python
from anthropic import Anthropic

client = Anthropic()

with client.messages.with_streaming_response.create(
    max_tokens=1024,
    messages=[{"role": "user", "content": "Describe a Victorian writing desk."}],
    model="claude-opus-5-6",
) as response:
    print(response.headers.get("request-id"))  # body not read yet
    body = response.text()  # body is read here
```

The `with` block is required, so that the response is reliably closed.